Browsing listed plugins from inside Claude Code requires v2.1.287 or later, where the command is `/plugin directory`. Outside Claude Code, the place to look is the claude.ai plugins page, subject to plan: Cowork needs a paid plan, while chat covers Free, Pro, Max, Ultra, Team, and Enterprise. A Team or Enterprise member who can't use the directory as a source may be in an organization whose Owner has removed it.